Section, an AI workforce transformation company, saw 82% of its team members use Claude, according to Anthropic's case study on the company. The case study sets that figure against a 5% benchmark for the overall workforce. It also reports that 50% of Section's team achieved productivity gains of at least 10%.